Priya maintains an invoicing server built on the Model Context Protocol (MCP). When a tool call arrives without a customer name, her code opens its own request back to the client and waits for an answer. She now wants to move to the 2026-07-28 version of the MCP specification and wonders whether that code can stay.

It cannot. Version 2026-07-28 introduced Multi Round-Trip Requests (MRTR), which replaced server-initiated requests. The change was breaking, and the earlier pattern is no longer supported. Under MRTR, Priya's server answers the `tools/call` with an `InputRequiredResult`, a result saying more input is needed, and places its question inside it. The client collects the customer name and retries the original call with the answer included. Her server then finishes the invoice and returns the final result.